> Style nit or real requirement? A teammate nested the send call inside the `with` block for the stream, and I want to hoist it above.

Leave it nested. To follow a Claude Managed Agents (beta) session with the Python SDK, the event stream is opened first and the `user.message` is sent second. Placing the send inside the block gives you that order:

```python
with client.beta.sessions.events.stream(session_id) as stream:
    client.beta.sessions.events.send(
        session_id,
        events=[
            {
                "type": "user.message",
                "content": [{"type": "text", "text": "Review the files in /contracts."}],
            },
        ],
    )

    for event in stream:
        match event.type:
            case "workflow_run.created":
                print(f"Run started: {event.name}")
```

Hoisting the call would send the message before the stream exists. After the send, still within the block, iterate with `for event in stream` and dispatch using `match event.type`, adding one `case` per event type you care about.